**What ground does GA4 Skills by Automations.app cover, and how many workflows come with it?**

According to its Claude marketplace listing, GA4 Skills by Automations.app provides 12 advanced workflows for Google Analytics 4 (GA4). The listing names six areas for them: reporting, metrics, acquisition, key events, attribution and data quality. Among the individual skills it lists are ga4-acquisition-scope-bridge for acquisition reports, ga4-key-event-rate-contract for key-event rates and ga4-freshness-realtime-triage for data freshness. The count of 12 and the word "advanced" are the listing's own description of the plugin, which Automations.app offers as independent, read-only skills that Google did not create or endorse.